**Q: Which predefined role does a reporting job need on Claude Models on Google Cloud (Anthropic managed)? And can it fetch the old `cost_report`?**

Grant it `roles/claude.admin`. No other predefined role carries the permissions for the reporting endpoints. The job authenticates with Google Cloud credentials, since Admin API keys don't work on this platform, and it calls the organization-level base URL.

Three reads are available:

- `GET /v1/organizations/analytics/usage` (beta; permission `usageAnalytics.list`)
- `GET /v1/organizations/analytics/cost` (beta; permission `costAnalytics.list`)
- `GET /v1/organizations/usage_report/messages`, the legacy usage report

The legacy cost report doesn't exist on this platform, so dollar figures come from `/analytics/cost`. With curl, both analytics endpoints need `anthropic-beta: analytics-usage-cost-2026-08-24` on every request.